Does this recipe-scaling folder ever talk to the internet? A meal-kit company's platform engineer needs the answer before Claude uses it, and the author has only said "I don't think so."

The folder is an Agent Skill, and an enterprise review settles the question by searching both its scripts and its instructions for network access patterns: `http`, `requests.get`, `urllib`, `curl` and `fetch`. An ordinary text search covers all five, with `recipe-scaler/` standing in for the Skill directory:

```bash
grep -rnE "http|requests\.get|urllib|curl|fetch" recipe-scaler/
```

Each match deserves inspection, because network access is rated a High concern as a potential data exfiltration vector. A separate checklist step confirms redirect destinations: if the Skill references external URLs, the engineer verifies that they point to expected domains. A link labeled as the company's nutrition database should lead to that database's domain.